Gareth, a platform engineer, pushes a centrally managed configuration that sends sandbox traffic through the company's own proxy. A developer writes to say that a dialog is asking for approval, and Gareth wonders why the setting did not simply take effect.

Claude Code 2.1.251 changed four kinds of server-managed settings to require approval before they apply. They are settings that:

- terminate sandbox TLS
- route sandbox traffic through your own proxy
- inject credentials
- weaken sandbox isolation

Gareth's proxy setting is the second kind, so it waits for approval.

The same version improved the managed settings approval dialog. It lists only the settings that changed since the user last approved them. A developer who approved an earlier configuration sees just the changes, which here means the new proxy setting.